Three features can't be assumed to work on Claude Models on Google Cloud (Anthropic managed) just because of their first-party Claude API status. Sending API spans to tracing destinations with OpenTelemetry counts as available only when the API tracing docs page lists this platform. The other two have not been verified as working or failing there, so they call for a test before any code depends on them: Managed Agents webhooks and thinking block-binding controls.